**What key and permission does Get Review Case need?**

*New to the admin side of the Claude API here. My team lead asked me to set up credentials for reading compliance review cases, and I don't know what kind of key to ask for.*

Ask for an Admin API key with the `read:compliance_review_cases` scope. A key of that kind can call the Claude API's beta Get Review Case endpoint, `GET /v1/compliance/review/cases/{case_id}`, which reads one compliance review case: a record of your organization's messages that Anthropic flagged and sent to you for review. Keep in mind when testing that a case your API key can't reach returns the same 404 as a case that doesn't exist.